To turn on the Files API for a self-hosted Claude Managed Agents server, give the server a place to keep file contents, since it has none out of the box. Servers on one host can choose `directory`. The choices `s3`, `gcs`, and `azure` are available only alongside `store.backend: postgres`. Whichever fits goes in `files.store.backend` (`CMA_FILES__STORE__BACKEND`), and while that key is unset the Files API stays off.